Higher quality, cheaper requests, faster responses and a successful model switch are different outcomes, and iterating on a Claude-powered app against a fixed eval can pursue any one of them. When the aim is cheaper or faster, the main quality score (the headline metric) must stay within noise of its baseline value. After a switch, the work is to recover that score on the other model. For a freshly built eval with clear room above the baseline, pushing the score up is recommended. In `/claude-api hillclimb`, this four-way choice is called the goal.